# The Microsoft 365 Connector for Claude: An Overview

The Microsoft 365 connector links Claude to a user's Microsoft account so that Claude can search, analyze, and act on Outlook email, the calendar, and OneDrive files. With a work or school account, SharePoint and Teams are added to that list. The user asks Claude for what they need, and Claude pulls the relevant information or takes the action.

Every Claude plan includes the connector: Free, Pro, Max, Ultra, Team, and Enterprise. Personal Microsoft accounts can be connected on Free, Pro, Max, and Ultra. A user connects one Microsoft account at a time, so someone who holds both a personal account and an employer's account has to pick one.

A *work or school account* is one that a company or school issues and that is tied to a Microsoft Entra tenant. Connecting it gives Claude access to four services: SharePoint, OneDrive, Outlook, and Teams. A user who isn't sure whether their account qualifies should check with their IT administrator.

For these accounts, reading and writing are treated differently. Claude can always search and analyze the user's data. Taking actions, such as sending email, updating the calendar, creating files, or sending Teams messages, depends on *write tools*, which an admin has to enable. Until the admin does so, the integration is read-only. When write tools are on, Claude's actions stay within the Microsoft 365 permissions that the user already holds. One limit applies in both states: Claude can't change Teams settings or permissions.